An internet provider's troubleshooting agent walks customers through Wi-Fi fixes over several turns on the Claude API. The developer capped each reply at two sentences and replayed saved transcripts, with the customer messages fixed in advance. Every turn finished sooner, so the change looked safe.

That test misses an effect. In a multi-turn agent, shorter replies change what the user sees, and so can change what happens next. A customer told only to restart the router may ask which box that is, and the conversation gains a turn. Fixed messages can't show this, because they were written in response to the longer replies.

Cutting output tokens is still a real latency lever, since Claude writes them one at a time. Measure the trim on an eval (a quality test set) whose user turns respond to the replies, and see whether the conversations still reach a fix.